**Mutable and locked fields of a vault credential**

Every credential stored in a Claude Managed Agents vault (a beta feature that needs the `managed-agents-2026-04-01` header) has two kinds of fields. Knowing which kind a field is tells you whether a change is an update or a replacement.

The mutable fields are the secret values, the `display_name`, and, for environment variable credentials only, `injection_location`. An update to an `mcp_oauth` credential, which holds OAuth tokens for an MCP server, looks like this in Python:

```python
client.beta.vaults.credentials.update(
    credential.id,
    vault_id=vault.id,
    auth={
        "type": "mcp_oauth",
        "access_token": "xoxp-new-...",
        "expires_at": "2099-12-31T23:59:59Z",
        "refresh": {"refresh_token": "xoxe-1-new-..."},
    },
)
```

The structural fields are `mcp_server_url`, `secret_name`, `token_endpoint` and `client_id`. They are fixed once the credential exists. A new value for any of them requires archiving the credential and creating another one.

`injection_location` has its own update rule. The object decides which parts of an outbound request receive the secret, through the booleans `header` and `body`. On update, each boolean merges separately, so sending `{"body": false}` turns off body substitution and keeps `header` as it was. At least one location must stay enabled, and an update that would disable both returns a 400 error.

These changes reach live work without a restart. The platform re-resolves credentials periodically, both during a session and over the vault's lifecycle, so a running session picks up a rotation, an archival or a deletion. An `injection_location` change travels the same path and governs the session's subsequent outbound requests. For `mcp_oauth` credentials, re-resolution does one more job: it refreshes an access token that has expired.